Oskar's nightly script clones a repository into a fresh directory and launches Claude Code to keep working unattended:

```bash
claude --bg
```

By hand in his terminal, this worked after he answered a prompt. From the script, in a new directory, it exits with `Workspace not trusted`.

The `--bg` flag starts a background session, and before Claude Code starts or restarts one, it checks workspace trust for the directory the session runs in. In an untrusted directory the outcome depends on where the command runs. From a terminal, the trust dialog appears and the session starts once it is accepted. From a script, or anywhere else a dialog can't appear, the command exits with the `Workspace not trusted` error.

Oskar should point the script at a directory he has already trusted by accepting the dialog from a terminal.